One heavy user of a screenplay-coverage service wants to adjust the monthly limit on what the service can charge her company. The developer, meanwhile, renamed the product two days ago and is still waiting for Anthropic's answer. The two events are connected.

The service is a live Linked billing app in the Claude Platform OAuth beta, and the limit is the customer's spend cap. From the moment a name, logo, homepage, or redirect URI change is saved until Anthropic approves it, any change to a cap is handled under the rules for caps while testing. Under those rules, each person who links while an app isn't live has to set a monthly spend cap of $50 USD or less.

The developer should explain that testing rules govern her cap edit for now. Organizations with invoiced billing avoid this, since their changes start no review.